Two shortcuts break an export of browser side panel conversations: filtering and deduplicating. Filtering fails because nothing on a chat or a `cowork_remote` remote session says that it came from the extension, so every one must be pulled. Deduplicating fails because a chat may carry on as a remote session, each holding material the other lacks. Both cautions apply to Claude Enterprise organizations exporting Claude in Chrome data through the Compliance API.